A client assertion in Claude Platform OAuth (beta) is a JWT with five required claims. `iss` is the identity provider's issuer URL, exactly as registered through Workload Identity Federation. `sub` is the back end's subject and must match the app's subject pattern if one is set. `aud` is the audience, `iat` the issue time, and `exp` the expiry, at most the issuer's maximum lifetime (1 hour by default) after `iat`.

```json
{
  "iss": "https://idp.example.com",
  "sub": "workload:prod:claude-integration-backend",
  "aud": "https://auth.claude.com",
  "iat": 1791230000,
  "exp": 1791230300
}
```